Every reporting deadline starts the same way for a grants writer at a housing nonprofit. He loses the first hour hunting for the right numbers and working out which system holds what.

A different deadline plays out in Claude Academy's tutorial "Claude for nonprofits in action: getting started." A grant report comes due, and Claude goes straight to the right tools and drafts it. That result depends on work done weeks earlier. An operations lead had asked Claude to learn where her organization keeps everything, answered a few quick rounds of questions, and connected the one tool that Claude couldn't reach yet. Claude saved that map of the organization's tools to memory. To follow the same pattern, the grants writer would complete this setup with Claude once, ahead of the deadline, and then ask Claude for the draft when the report is due.